The quick first pass in the model x effort x thinking sweep is where the measured search handles a larger Claude model or a higher effort level for a Claude API workload. Both count as paid levers, latency changes that add cost, yet their cost per task is known only after they have run. The sweep therefore lets them into that pass and judges each on the cost measured there.